An IT lead at a logistics company routes all AI traffic through Amazon Bedrock. After rolling out the Claude for Outlook add-in, he wonders why an older Claude model that his team uses elsewhere can't be used for email.

The way the add-in connects decides which models it offers. Through a third-party platform, meaning Amazon Bedrock, Vertex AI, Microsoft Foundry, or an LLM gateway, Claude for Outlook supports Claude Opus 4.7 and later and Claude Sonnet 5 and later. Earlier model generations are not available in Outlook on those platforms, so he needs a model from one of those two ranges.

People who sign in with a Claude account and connect directly to Anthropic pick from the model menu instead, and its contents depend on their plan and their organization's settings. For failed messages or a missing model menu, Anthropic provides troubleshooting steps for third-party platforms.